A request for one spend limit (a configured cap on metered spend) has to say which limit it wants. On the Claude API's beta Get Spend Limit endpoint, the caller does this by putting the limit's ID in the URL path. With the ID in a shell variable, the URL is:

```
https://api.anthropic.com/v1/organizations/spend_limits/$SPEND_LIMIT_ID
```

That final segment is the string parameter `spend_limit_id`, and the endpoint has no other path parameter.